A publishing house wants to screen manuscripts that editors upload to Claude and has no rules for chat messages. Its developer plans a server that understands uploads and ignores everything else.

That design breaks two parts of Inference hooks, the Claude Enterprise feature that holds prompts, tool calls and, in beta, files for an AI security server's allow or deny verdict. **Test connection** sends only a test prompt, never a file frame (the message sent for a checked file). After the circuit breaker trips, its recovery checks also send only a prompt.

If the server doesn't answer that recovery prompt, the breaker stays tripped until **Enforce verdicts** is turned back on. The developer should make the server return a valid verdict for prompts as well as files, even though the real rules concern only manuscripts.